**Incident walk-through: an environment key turns up in a build log**

A team runs Claude Managed Agents with a self-hosted sandbox, meaning the environment has `config.type: "self_hosted"` and the agent's tools execute on the team's own servers. One morning an engineer spots a string starting with `sk-ant-oat01-` in a CI log.

*Which credential is it?* A self-hosted setup uses three. A webhook signing key (`ANTHROPIC_WEBHOOK_SIGNING_KEY`) begins with `whsec_`, verifies webhook signatures, and matters only to teams using webhook-driven wake. The work-item `secret` (`ANTHROPIC_WORK_SECRET`) is issued per session. The `sk-ant-oat01-...` format identifies the third, `ANTHROPIC_ENVIRONMENT_KEY`.

*How far does it reach?* An environment key is scoped to the work queue of a single environment, the queue that the team's worker polls for work items. The team created it with the "Generate environment key" action on that environment's Console page. Console-generated environment keys do not work on Claude Platform on AWS or on Claude Models on Google Cloud (Anthropic managed), where workers authenticate differently.

*Can Anthropic kill the key at once?* No. Fast revocation of a leaked environment key is outside what Anthropic can do. Custody and rotation belong to the customer, so the team rotates the exposed key and keeps the replacement in a secrets manager.

*What else did the review surface?* The engineer asks which other safeguards the team had assumed Anthropic supplied. Three more turn out to be beyond Anthropic's reach: it cannot verify the team's container image or supply chain, it cannot sandbox tool execution inside that container, and it cannot enforce retention once tool output has arrived on the team's infrastructure. Each becomes a follow-up task with an owner on the team.